**Extended thinking (deprecated) and its `tool_choice` limits**

Extended thinking, a deprecated thinking type in the Claude API, accepts two of the four `tool_choice` values. `auto` and `none` work, while `any` and `tool`, which force a call, return a 400 error. Adaptive thinking works with `auto` and `none` as well. When the real need is a guaranteed shape for a tool's input or for the answer, use strict tool use or structured outputs alongside thinking.